**Anything to settle before I click Create on a Compliance Access Key?**

*First time doing this for Claude Enterprise. Apart from the scopes, is there a choice I can't revisit?*

Yes: which organizations the key covers. A Compliance Access Key's access is set when it is created, and the two options are made in different places.

- A single-organization key comes from the API settings page in claude.ai (**API** under **Organization settings**) and can access that organization only.
- A parent-organization key can access every organization under the parent. You create it under Centralized Management at admin.claude.com instead of on the claude.ai page.

List the organizations your Compliance API integration must reach, then go to the matching site.